Between the moment Claude picks a tool in Claude Code and the moment the tool runs, a user's script can step in. It sees the planned action and has four options: let it through, block it, ask the user to confirm, or change its parameters. A matcher, for instance `"matcher": "Write"`, limits the check to particular tools. The hook event that opens this window is PreToolUse, described in Anthropic's hooks article of December 11, 2025 as the most commonly used one.